**I own our Content Security Policy and a ticket for the Claude button just landed. What's the full checklist?**

There are three items for the Claude Platform OAuth sign-in and Linked billing buttons:

1. **Logo:** nothing to add. The SVG sits inside the button element, so no Anthropic host is needed for it.
2. **Styles:** if your policy forbids inline styles, the rules from the button's `<style>` block go into your site's style sheet instead of the `<head>`.
3. **Forms:** if the button submits a form and your policy has a `form-action` directive, add `https://auth.claude.com` to that directive, because your route redirects there.

Since Claude Platform OAuth is a prerelease Beta Service, its endpoints, parameters and behavior can change during the beta, and it might not be suitable for production use.